"The browser accepted my password, so why won't it just finish?" asks Dele, who builds dashboards for a logistics firm. Claude Code abandoned his sign-in to a shipping-data service at the last step, with the error "Issuer mismatch in authorization response".

The stop is deliberate. The service is an MCP server with an OAuth sign-in, in which the authorization server redirects back to Claude Code with an authorization code for Claude Code to exchange. Claude Code compares the redirect's `iss` parameter with the issuer it expected from the server's OAuth metadata. A wrong issuer at this step is how an authorization server mix-up attack looks, so Claude Code fails the sign-in instead of exchanging the code.

Dele can try again from `/mcp`. If the mismatch repeats, the server operator has to fix it on the server side.